**Which query finds risk acceptances on Security posture controls?**

*My lead wants to review each case where a teammate decides to live with an unmet control.*

Match the `accepted_risk` status on attestation activities from the Claude Compliance API Activity Feed, as stored in your security information and event management (SIEM) system:

```sql
type == "org_security_control_attestation_updated"
AND status == "accepted_risk"
AND actor.type != "system_actor"
```

The query is in no particular language, so adapt its syntax. It fires when someone accepts the risk of not meeting a security control, which lets a second person such as your lead review the decision. Keep the last line. An automatic change, such as an attestation that ended (`lapsed`), comes from a `system_actor` and keeps the `status`, but it is not an acceptance.